**Effort estimate: allowing 300,000-token answers in our Java batch pipeline**

*Request.* The publishing team asked whether our nightly job, which uses Claude's Message Batches API (asynchronous Messages API requests at half the standard price) through the Java SDK, could produce much longer documents per request.

*What exists.* A beta lifts the `max_tokens` cap for batches to 300,000. It is switched on by giving `.addBeta(...)` the string `output-300k-2026-03-24`.

*Blocking item.* The job currently runs on Claude Sonnet 5.6. That model lacks support for this beta, and so does Claude Opus 5.6. The higher cap would require a move to a model that does support it, and the code work below should wait for that decision.

*Code work.* Adopting any beta feature for a batch touches four places:

- Calls move from `client.messages().batches()` to `client.beta().messages().batches()`.
- `BatchCreateParams` and `BatchResultsParams` are imported from `com.anthropic.models.beta.messages.batches`.
- Variables and signatures that hold results take `Beta`-prefixed types, such as `BetaMessageBatch`.
- The outer `BatchCreateParams` builder gets the `.addBeta(...)` call.

*Risk.* The import step is easy to overlook. Beta and non-beta params classes have identical simple names, so the body of a method that builds a `BatchCreateParams` looks the same in both versions, and only the import determines which class it uses. Our weekly summary job stays on the standard path, so the codebase will contain both. Each file should import the `BatchCreateParams` from the package that corresponds to the client path it calls.